Skills and plugins are two ways to extend the unified Claude experience, in which chat and Claude Cowork share one conversation. A skill is a written account of how you like a task done, and Claude follows its steps whenever that task comes up. A plugin is a bundle: it packages skills together with connectors, the links to apps such as Google Drive or Slack, for a particular role. You can use existing skills and plugins, write custom skills, or build your own plugin with Claude.